**Q: Terminal install for Claude Code. Commands?**

Three of them, in this order:

```
curl -fsSL https://claude.ai/install.sh | bash
cd <your-repo>
claude
```

The first line runs the install script. The second moves you into your repository, so replace `<your-repo>` with its path. The third starts Claude Code there. After it starts, run `/init` once, and Claude will read the project and write a `CLAUDE.md` file with your build commands and conventions.

If you're an admin offering this route in a company rollout, test the install command in your own environment before announcing, to catch proxy or firewall issues early. Anyone who'd rather skip the terminal can use the Code tab in Claude Desktop.